Destroying or replacing a service account with the public beta Anthropic Terraform provider archives it, and by default Terraform refuses to do either. Getting past that refusal takes two steps: first turn the protection off and apply that change, then carry out the destroy or replacement. The setting is the optional Boolean `deletion_protection` on `anthropic_service_account`, which is `true` unless configured otherwise.

```terraform
resource "anthropic_service_account" "example_service_account" {
  name                = "ci-deploy-bot"
  deletion_protection = false
}
```